**`output_format` in the Anthropic Python SDK**

The `output_format` argument in the Anthropic Python SDK, v1.0 and later, behaves differently depending on the value it receives for structured outputs. A schema dictionary raises a `TypeError`, and such schemas belong in `output_config`. A Pydantic model given to `parse()` or `stream()` keeps working with no change and no beta header, because the SDK sends it to the Claude API as `output_config`. In argument form, with `Model` standing for a Pydantic class:

```text
output_format={...}    raises TypeError
output_format=Model    works with parse() or stream()
```